A platform engineer at a logistics company already calls Claude through Amazon Bedrock. Her team now wants software that can work through a multi-step job on its own, and she asks whether it can be built where their AWS work already happens.

Anthropic announced that Claude Managed Agents for Amazon Bedrock became available in public preview. With it, Bedrock customers can build autonomous agents while AWS manages the infrastructure and the data processing. Claude Managed Agents is Anthropic's suite of composable APIs for building and deploying agents at scale.

The release gave AWS customers another way to build with Claude Managed Agents, alongside Claude Platform on AWS. Because her team is on Bedrock, the engineer can build under the governance and infrastructure it already uses. To deploy a first agent, she can read the Claude Managed Agents documentation or the Amazon Bedrock documentation.